Sofia tracks finished support tickets with a Claude Code mod, a JavaScript plugin that draws a counter pane. She ran `/clear`, the pane showed 0, and her next button press saved that value plus one, so 1 replaced the 40 she had stored.

Her mod copies the count from `$.store`, the store that lasts between sessions, into `$.state`, the reactive session state, only at `session.start`. The commands `/clear`, `/resume`, and `/branch` reset `$.state` values to their defaults and fire the `classic.SessionStart` event. Without a hook for that event, the drawing shows the default, and a callback that saves the `$.state` value overwrites what was stored.

The mod has to copy the value again in that hook:

```javascript
on('classic.SessionStart', { source: ['clear', 'resume', 'fork'] }, async ($, e, next) => {
  const saved = Number((await $.store.get('count')) ?? 0)
  await update($, count, () => saved)
  return next(e)
})
```

Here `count` is the mod's atom, its named `$.state` value.